CloudEagle.ai integrates with the Claude Compliance API to give IT and security teams first-party visibility into who uses Claude and whether their access is current. It pairs activity data with usage and spend analytics and with automated provisioning and deprovisioning. As a result, Claude is governed alongside every other SaaS and AI tool. The Compliance API is available to Claude Enterprise plans and Claude Platform customers.